What a group is called, how it is described, which roles it holds, how it was created and when it was created or last changed can all be read from the Claude API's List Compliance Groups endpoint. For every group that `GET /v1/compliance/groups` returns, those details sit in `name`, `description`, `roles`, `source_type`, `created_at` and `updated_at`, and the group's identifier sits in `id`.